**Q: The team that runs our model gateway says it now forwards the `thinking.block_binding` field and the `thinking-binding-controls-2026-08-01` beta. Will self-hosted Claude Managed Agents start sending them by itself?**

You have to turn that on. With `inference.provider: gateway`, the setting `inference.thinking_binding` defaults to `false`, unlike the `true` default with the other providers that support it. That setting decides whether the server sends the field and the beta, which relate to passing a model's earlier thinking back so that it keeps its reasoning.

A gateway that forwards both is the case for changing the default, so set `inference.thinking_binding` to `true` in the settings file and restart the servers. Confirm first that the gateway uses `format: anthropic-messages`, because the setting doesn't apply to other gateway formats. While it stays off, models that omit thinking text by default lose their earlier reasoning with no error.